After adding one variable meant to quiet Claude Code's background connections, a network administrator named Olu still sees requests to `api.anthropic.com` each time Claude is about to read a web page. He assumed a single switch covered everything.

The switch he set, `CLAUDE_CODE_DISABLE_NONESSENTIAL_TRAFFIC`, opts Claude Code out of all non-essential traffic at once, session quality surveys included. Two things fall outside it, and each has a separate opt-out:

- The WebFetch domain safety check, which sends a hostname to Anthropic for comparison with a blocklist, is turned off with `skipWebFetchPreflight: true` in settings.
- Official plugin marketplace auto-install is turned off with `CLAUDE_CODE_DISABLE_OFFICIAL_MARKETPLACE_AUTOINSTALL`.

Olu should weigh two side effects. Skipping the check lets WebFetch attempt any URL without consulting the blocklist, so `WebFetch` permission rules are the way to restrict domains. Setting `CLAUDE_CODE_DISABLE_NONESSENTIAL_TRAFFIC` also disables feature-flag evaluation, which can make Remote Control unavailable.